A freelance designer on a Max plan keeps hitting her limits by midweek and has started a spreadsheet where she guesses which tasks used the most. Claude Code can show her this directly. On Pro, Max, Ultra, Team, and Enterprise plans, running `/usage` at the Claude Code prompt displays a breakdown of what counts against the plan limits. It has three parts: attribution of recent usage, recommendations for changes, and rows for loops (recurring scheduled tasks).

She presses `d` to see the last 24 hours and `w` to see the last 7 days. The numbers are approximate, and Claude Code works them out from the session history stored on that one machine. Her laptop's breakdown leaves out whatever she did on her desktop computer and anything she did on claude.ai.